Authentication keeps failing for a ticketing company's refund agent. The company reaches Claude through Claude Platform on AWS, runs the agent's tools in its own containers, and started its job-polling process with an `sk-ant-oat01-...` key generated on the Console's environment page.

Claude Managed Agents (beta) does support self-hosted environments on Claude Platform on AWS, but environment keys generated in the Console do not work against the AWS endpoint. The worker, meaning the process that polls for work and executes tools, has two valid ways to authenticate: AWS IAM with SigV4, or an API key generated in the AWS Console.

Permissions need one more step. The company attaches the managed policy `AnthropicSelfHostedEnvironmentAccess` to the worker's principal. One limit to plan around: session creation on this platform rejects memory stores for self-hosted environments.